What counts in a shopping or merchant agent's turn is its outcome: which ids went into the last presentation call, what fields the staged change carries, and how the cart and the memory store look once the turn ends. Reply wording enters the grade solely through required or forbidden strings, which the case shape expresses as:

```json
"reply_includes": ["..."], "reply_omits": ["..."]
```

Grading final tool arguments and resulting state this way is an authoring rule of the commerce-evals skill in anthropics/commerce-agents.